The Clinical Trial Forecast style guide (Anthropic's anthropics/life-sciences repository) bars model-invented names from the report's Summary and narrative prose. The ban covers parameter ids, Greek symbols, mixture or component labels, scenario codes and any other name the model invented. The stated reason is that a reader outside the project cannot follow them. Prose names every quantity by what it is and explains every scenario in a clause. Ids and symbols belong only in the appendix and the parameter table, where each is introduced once with its plain name.